**Q: I assume the Lambda example in Anthropic's Code Modernization Playbook updates stock live but still leaves reorder alerts to the nightly run?**

A: It doesn't wait for the nightly batch. The playbook's illustrative Python3 AWS Lambda function, `lambda_handler`, loops over `event['Records']`, parses each record's body with `json.loads(record['body'])` and updates stock in DynamoDB through `update_item`, using this expression:

```python
UpdateExpression="SET qty_on_hand = qty_on_hand + :qty_change",
```

Right after the update, it sends a reorder alert if quantity on hand is at or below the reorder point:

```python
if response['Attributes']['qty_on_hand'] <= response['Attributes']['reorder_point']:
    send_reorder_alert(response['Attributes'])
```

When an exception occurs, the function logs it with `logger.error` and then re-raises it.